**Q: If my question could mean more than one thing, does the enterprise-search plugin have Claude guess or ask me?**

It leans toward asking, within limits. The search-strategy skill in the enterprise-search plugin, part of the GitHub repository anthropics/knowledge-work-plugins, tells Claude to prefer one focused clarifying question over guessing when a search query is ambiguous. The skill restricts that question to two situations. In the first, there are genuinely distinct interpretations that would produce very different results. In the second, the ambiguity would significantly affect which sources to search, a source being a connected company tool such as chat, email, cloud storage or a wiki. Outside those two situations, the skill does not call for a clarifying question.